During a code review at a logistics firm, Hiroshi sees that a teammate changed one setting so that the Claude API itself would retry declined requests on another model. He wonders whether that setting is enough, and whether the feature is past its beta.

The setting alone is not enough. The teammate set the `fallbacks` parameter to `"default"`, and this mode requires a header:

```
server-side-fallback-2026-07-01
```

Server-side fallback, in which the API retries a declined request on a fallback model, was in beta as of July 24, 2026, the date Anthropic announced the default mode. In that mode the retry goes to the model Anthropic recommends for the refusal category, and the refusal stands for categories with no recommended fallback.

Hiroshi asks the teammate to add the header to those requests and to leave a comment noting the beta status.